An architect named Ingrid wants her load balancer to see which tool a Model Context Protocol (MCP) request calls. Her first sketch puts the method and resource address into the URL, and she soon runs into slashes and question marks that need escaping.

SEP-2243 (created 2026-02-04) mirrors such data into HTTP headers like `Mcp-Method` and `Mcp-Name` instead of the URL path, and lists five advantages. All widely used load balancers support header-based routing. Clients and servers can support multiple MCP versions more easily. The existing Streamable HTTP endpoint structure stays unchanged. Header values can hold characters such as `/`, `?` and `#` that URLs would require encoding. Very long values avoid URL length limits.

Ingrid keeps her single endpoint and routes on the headers. Since the SEP is Final and preserved as a historical record, she relies on the current MCP specification for binding requirements.